The head of e-commerce at a cycling-gear store has been told to cut advertising that brings in nothing. Her spend is spread over several platforms, and she does not want any fix made without her say.

She can use `/wasted-spend`, a command in the Windsor.ai for Paid Media plugin, which Windsor.ai makes for Claude.

```
/wasted-spend
```

The command finds ad spend that is not converting across all connected ad platforms and fixes it after the user approves. It works in two steps: finding the non-converting spend, then applying the fix, with her approval required in between. It differs from the plugin's `/optimization-review` command, which is read-only and never applies anything.